**Cirra AI Salesforce Admin: what the plugin contains**

Cirra AI Salesforce Admin is a plugin for Salesforce administration that appears in the Claude marketplace on claude.com. It is built to be used with the Cirra AI MCP Server, and it includes a connector named Cirra AI that connects to mcp.cirra.ai.

Besides the connector, the marketplace listing shows two other kinds of component. The first kind is the skill, a named unit of expertise aimed at one area of Salesforce work. Six skills are shown: sf-apex, sf-audit, sf-cms, sf-data, sf-diagram and sf-experience-cloud. The second kind is a hook called PreToolUse, which runs before a tool call.

Two of the skills illustrate how different their outputs can be. The sf-apex skill produces and reviews code written in Apex for Salesforce. According to the listing, it applies 2026 best practices and 150-point scoring, and it does this work using the Cirra AI MCP Server. Writing Apex classes, triggers, test classes and batch jobs are among the tasks it is intended for.

The sf-diagram skill produces Salesforce architecture diagrams. It creates them with Mermaid and has an ASCII fallback. The subjects it is meant to visualize include OAuth flows, data models (ERDs), integration sequences, system landscapes and role hierarchies. A developer who needs a new trigger would turn to sf-apex, while one who wants to see the data model laid out would turn to sf-diagram.